**Does signing someone out via API kick them out of Claude Code? How fast?**

Yes, when the app relies on an OAuth token issued to that member for your organization. The Claude API's Sign Out User endpoint, `POST /v1/organizations/users/{user_id}/sign_out`, ends those tokens, so apps such as Claude Code must sign in again.

A token almost always stops working at once, but it can take up to an hour, so don't treat the cutoff as guaranteed to be instant. The member's Claude Code cloud sessions and routines are not ended by the call. The endpoint is in beta for Claude Enterprise organizations and requires the header `anthropic-beta: admin-user-sign-out-2026-10-08`.